A public library's cataloguing helper began as a Python prototype. Now one engineer is porting it to the Java backend and another to a Go service, and neither finds a field spelled the way the prototype spells it.

The capability exists in those SDKs under different names. In Claude Managed Agents (beta), creating a session, which is an agent instance within an environment, takes a field naming the agent and an optional list of events that seeds the session and starts its work. The spellings are:

| Python | Java, PHP | C#, Go |
| --- | --- | --- |
| `initial_events` | `initialEvents` | `InitialEvents` |
| `agent` | `agent` | `Agent` |

The Java engineer therefore looks for `initialEvents` and keeps `agent` as it is. The Go engineer uses `InitialEvents` and `Agent`. A later PHP port would follow the Java spellings, and a C# port would follow the Go ones.